`plot_trajectories` and `plot_summary_bars` are the Python helpers that the Claude Cookbook context engineering notebook (March 20, 2026) defines to compare context-management strategies. The first draws context tokens per turn, cached tokens included, with dashed vertical lines where tool-result clearing fired and dash-dot lines for compaction. Its `triggers` argument adds configured trigger thresholds as dotted horizontal reference lines. The second shows side-by-side bars of final context size and file reads. Here `results` maps session labels to session results:

```python
plot_trajectories(results, triggers={"clearing": 20000, "compaction": 50000})
plot_summary_bars(results)
```